Every laptop at Tomás's fintech employer is enrolled in the company's device management system. As security engineer, he worries that a developer could simply edit whatever file holds the company's Claude Code rules.

Endpoint-managed settings fit his case. They are Claude Code settings deployed to devices through MDM (device management) configuration profiles, registry policies or managed settings files, and they are best for organizations with MDM or endpoint management. On enrolled devices they give stronger security guarantees, because the settings file can be protected from user modification at the OS level.

The alternative, server-managed settings, is fetched from Anthropic's servers on Claude for Teams and Claude for Enterprise plans. It is best for organizations without MDM, or for users on unmanaged devices. One exception affects Tomás: endpoint-managed settings don't reach cloud sessions in Anthropic-hosted environments, so if developers run those, he should configure server-managed settings as well.